**We use a customer-managed encryption key on our default Claude workspace. Does that have any bearing on our organization webhooks?**

It can. If the default workspace's key encrypts your webhook endpoint's name, description, or signing secret, a failure of that key might stop every event from reaching you until the key works again. That includes unrelated event types, such as storage events, and it includes the `external_key.failed` event for that very key.

A silent endpoint therefore doesn't show that the key is healthy. Organization webhooks are in beta on the Claude API, and key events aren't meant to be your only signal: alert on `cmek_key_disabled`, `cmek_key_network_blocked` and `cmek_key_unreachable` from the Messages API too, and catch up on missed events at a regular interval.